**How the "format" prompt runs in the course's example client**

The "format" prompt, in the example Model Context Protocol (MCP) client of the Claude Academy course "Claude with Amazon Bedrock", runs as a short sequence. The client takes the prompt with the chosen document ID interpolated and feeds it directly to Claude as a user message. Claude therefore receives both the instructions and the document ID. In this example flow, Claude then uses the available tools to fetch the document's content and responds with the reformatted result.